Organizations that already send model traffic through their own intermediary service don't need to adopt Claude apps gateway to do the same for Claude Code. They can point Claude Code at the product they run today, which is called an LLM gateway. The requirement concerns the interface rather than the vendor: the product must expose a supported API format. Two limits come with this route. Third-party gateways receive no endorsement, maintenance, or auditing from Anthropic, and using a gateway to reach non-Claude models is unsupported.